**Q: I remember fast mode being a preview-only thing for Claude Opus. Is that still the picture? We're choosing between Opus 5, Opus 5.5 and Opus 5.6.**

Its status depends on the model. Fast mode, the premium option for up to 2.5x higher output tokens per second, stands as follows:

| Model | Fast mode status |
| --- | --- |
| Claude Fable 5.2 | Available |
| Claude Mythos 5.2 | Available |
| Claude Opus 5.5 | Available |
| Claude Opus 5.6 | Available on Claude Models on Google Cloud (Anthropic managed) and Claude Models on Google Cloud (Google managed) |
| Claude Opus 5 | Research preview |

Of your three candidates, only Claude Opus 5 is in research preview. For Claude Opus 5.6, those two Google Cloud offerings are the ones to look at. Whichever you pick, confirm it is listed for your platform and check whether it needs a beta header.